To mine patterns that the 22 existing detectors miss, Claude waits until step 5 of SKILL.md has left `$FRAUD_OUT_DIR/referrals.final.json` in place. It then passes six arguments to the Workflow tool:

```
{ corpusDb, quarter, lob, pluginRoot, dataRoot, outDir: $FRAUD_OUT_DIR }
```

The scriptPath for that call is:

```
${CLAUDE_PLUGIN_ROOT}/skills/fraud-detection/workflows/propose-detectors.js
```

These instructions come from PROPOSE-DETECTORS.md in the fraud-detection skill of Anthropic's anthropics/healthcare GitHub repository.